`opentelemetry.trace.propagation.tracecontext` is the Python module that provides `TraceContextTextMapPropagator`. Calling its `inject(headers)` adds the active span's trace context to a headers dict, so Claude API spans nest under yours without the Anthropic SDK. This example posts a user message to a Managed Agents session, which uses the `managed-agents-2026-04-01` beta header:

```python
import os
import httpx2
from opentelemetry.trace.propagation.tracecontext import TraceContextTextMapPropagator

headers = {
    "x-api-key": os.environ["ANTHROPIC_API_KEY"],
    "anthropic-version": "2026-10-21",
    "anthropic-beta": "managed-agents-2026-04-01",
    "content-type": "application/json",
}
TraceContextTextMapPropagator().inject(headers)

httpx2.post(
    f"https://api.anthropic.com/v1/sessions/{os.environ['SESSION_ID']}/events",
    headers=headers,
    json={
        "events": [
            {
                "type": "user.message",
                "content": [{"type": "text", "text": "Summarize the open issues"}],
            },
        ],
    },
)
```